Yuki is a mobile developer who spends mornings with the payments division and afternoons with the media division. Each division hosts its own sign-in service for Claude Code, and every time she changes over she is asked to log in again. She suspects that her laptop is losing credentials.

Nothing is broken. Each division runs its own Claude apps gateway, and each gateway is a separate deployment with its own config. Claude Code keeps one gateway sign-in per `CLAUDE_CONFIG_DIR` directory. One directory therefore can't hold the payments sign-in and the media sign-in together.

As long as Yuki switches between the two gateways under the same `CLAUDE_CONFIG_DIR` directory, she should expect to sign in again at each switch, and she has no fault to report to either division's administrators.